Protected files, in the Zoom Meeting SDK for Windows, are eight SDK files that cannot be re-signed or given new digital signatures. The deployment guide in the partner-built Zoom plugin of Anthropic's knowledge-work-plugins repository names them under the heading "Protected Files (DO NOT Re-sign)" and warns that re-signing them causes Error 105035 and fatal errors. Five are executables and three are DLLs:

```
CptControl.exe
CptHost.exe
CptInstall.exe
CptService.exe
CptShare.dll
zzhost.dll
zzplugin.dll
aomhost64.exe
```